Anthropic's Claude Tag guide for startups (November 2026) advises teams that are unsure where to go next to tag Claude and ask what it has learned about their org and which use cases it would expand to. The authors, who spoke with eight startups, concluded that the "wow moments" weren't always about speed. Often Claude found something no one had asked it to look for. Sometimes the surprise was its restraint, and sometimes it was an unexpected exchange.